**Agent-loop caching layout: fixed marker plus moving breakpoint**

The robust agent-loop layout for Claude prompt caching uses two breakpoints. An explicit `cache_control` marker goes on the last block of the static system prefix, giving the expensive shared part a guaranteed read point that survives whatever later happens in `messages`. A top-level `cache_control` field adds automatic caching for the growing conversation tail, on models and platforms where it is available.

```json
"cache_control": {"type": "ephemeral"},
"system": [
  {"type": "text", "text": "<static agent instructions>", "cache_control": {"type": "ephemeral"}}
]
```